When Omar took over IT for a regional logistics firm, nobody could tell him which virtual machines existed on Google's cloud or which storage was connected to each one. Before changing anything, he wants to look around.

Three tools in the Google Compute Engine MCP server, a plugin on the Claude marketplace, are named for this kind of inspection:

```
list_instances
get_instance_basic_info
list_instance_attached_disks
```

An instance is a single virtual machine. By their names, list_instances enumerates instances, get_instance_basic_info fetches basic information about one, and list_instance_attached_disks shows the disks attached to an instance. An MCP server is a server that offers Claude a set of tools, and these three appear in the tool list of the Google Compute Engine listing, matching Omar's questions about what is there and what is attached to it.